**What does `is not available after the last message` mean? I trimmed my follow-up request and an MCP tool call now errors.**

This is one ending of the Claude API error `was found without a corresponding ... block`. A server tool was still waiting to run, meaning its `mcp_tool_use` or `server_tool_use` block had no result block, and your trimmed request no longer defines that tool. The other ending with the same meaning is ``but no `<name>` tool was provided``, where `<name>` is the tool's name, such as `web_search`.

Send the same `tools` array as before. Because yours is an MCP tool, send the same `mcp_servers` too. This case comes first in the diagnosis, so when the message has either ending, apply this fix whatever the previous `stop_reason` was.